Spans for API-run calls, as OpenTelemetry records them for Claude Managed Agents with async tools, are allowed to share time with model requests. Such a span sits as a child under the turn span in which its call runs, and its time range can overlap model requests. Code that reads the trace shouldn't assume a strict sequence of request, call, request. The Managed Agents beta header is `managed-agents-2026-04-01`.